**Questions and answers on the coding-agent rules in "Ship Your First Managed Agent"**

These answers follow the AGENTS.md file of the "Ship Your First Managed Agent" workshop in Anthropic's anthropics/cwc-workshops repository, where a coding agent builds on Claude Managed Agents for a learner.

**How are cloud resources created?**
They go through `state.sync(...)` and no other route. Each `name=` carries `state.name(...)` and each `metadata=` carries `state.owner()`.

**Why is that pattern required?**
A whole room may be using one API key, and the pattern is what keeps one person's resources apart from another's.

**Can the coding agent show the API key while debugging?**
No. It must never print, log or paste the key, and it must never place the key in a prompt, an event or a resource.

**Who removes resources afterwards?**
The script `python cleanup.py` deletes or archives them safely. The coding agent does not delete or archive anything through the API itself.

**Which SDK version was the workshop tested with?**
It was tested with `anthropic==0.116.0`. The comments on the workshop's stub functions give call shapes, and if one of them disagrees with a newer SDK, the coding agent reports the disagreement instead of guessing.

**What vocabulary should explanations use?**
Explanations use the platform's exact names. AGENTS.md lists ten: agents, environments, sessions, events, skills, custom tools, multiagent, threads, memory stores and session outputs.